**Client session ID and the local session record**

The client session ID determines the boundaries of a local session record in the Compliance API: each record of a Claude Enterprise session on a user's machine corresponds to exactly one such ID. Opening a new conversation in the client starts another record, and so does clearing the context. For the Claude Science desktop app there is one more case, in which a conversation that continues across some app updates shows up as two sessions. All of this is expected behavior.